**One string input for two kinds of record**

A single identifier is enough to fetch either a product such as MUG-9 or a supplier such as SUP-2 in Anthropic's Python inventory agent for the Claude API. Claude supplies it as a required string called `id`, the lone property in the tool's object-typed `input_schema`. The program pulls it from each `tool_use` block in the response:

```python
for block in response.content:
    if block.type == "tool_use":
        print(f"[tool_use] {block.input['id']}")
```

The tool defined with this schema is `get_record`.